If something goes wrong in the Claude Desktop Code tab and you can trigger the same failure with the standalone `claude` command in your terminal, you can look for a matching bug report or submit your own. The place for both is GitHub Issues for Claude Code, at https://github.com/anthropics/claude-code/issues. Logs may reveal file paths and environment details, so read excerpts through before they go into a public issue.